`ANTHROPIC_SESSION_ID` and four companion variables make up the environment of a per-session container in Claude Managed Agents self-hosted orchestration. Four values come from the `work` item yielded by the work poller, while `ANTHROPIC_BASE_URL` is simply passed through. The secret belongs only in the sandbox serving that session and must never be logged. In Python:

```python
env = {
    "ANTHROPIC_SESSION_ID": work.data.id,
    "ANTHROPIC_WORK_ID": work.id,
    "ANTHROPIC_ENVIRONMENT_ID": work.environment_id,
    "ANTHROPIC_BASE_URL": base_url,  # passed through
    "ANTHROPIC_WORK_SECRET": work.secret,
}
```